**"I typed yes, and Claude Code heard no"**

A platform engineer at a robotics startup meant to loosen the Claude Code sandbox for her team and wrote this in the company's managed settings, the policy deployed to every developer's machine:

```json
{
  "sandbox": {
    "allowUnsandboxedCommands": "yes"
  }
}
```

The sandbox didn't loosen. `"yes"` isn't a valid Boolean, and Claude Code v2.1.283 or later treats an invalid Boolean in the managed `sandbox` block as whichever value keeps the sandbox strictest until it is fixed. `allowUnsandboxedCommands` loosens the sandbox, so it counts as `false`. A key that switches on the sandbox or one of its restrictions, such as `enabled` or `network.allowManagedDomainsOnly`, would count as `true`.

Two cases are handled differently: a quoted `"true"` or `"false"` counts as that Boolean, and an invalid `failIfUnavailable` is dropped. Her fix is to replace `"yes"` with `true`.